**Collecting contact details in one MCP elicitation**

A name, an email address and an age can come back from the user together in one client result:

```json
{"action": "accept", "content": {"name": "Monalisa Octocat", "email": "octocat@github.com", "age": 30}}
```

A Model Context Protocol (MCP) server (specification version 2026-07-28) obtains this by listing each field with a type and a `description`, adding constraints such as `"format": "email"` and `"minimum": 18`, and marking `name` and `email` as required. That list is the `requestedSchema` of a form mode `elicitation/create` request:

```json
{
  "type": "object",
  "properties": {
    "name": {"type": "string", "description": "Your full name"},
    "email": {"type": "string", "format": "email", "description": "Your email address"},
    "age": {"type": "number", "minimum": 18, "description": "Your age"}
  },
  "required": ["name", "email"]
}
```